Farah is setting up a new Windows laptop for a web project whose build helpers are all `.sh` scripts. Claude Code stops with an error saying that it requires either Git for Windows (for bash) or PowerShell, and she wants to know what to install.

Either shell fixes the error:

* **PowerShell 7**, from https://aka.ms/powershell, provides `pwsh`.
* **Git for Windows**, from git-scm.com/downloads/win, provides bash. During setup she selects "Add to PATH", and she restarts her terminal after the installation finishes.

Git for Windows suits Farah's project better. Installing it enables the Bash tool in Claude Code, which is useful for work with Bash-based scripts and tooling. A colleague with no such scripts could choose PowerShell 7 alone, since Claude Code uses its PowerShell tool when Git Bash is absent.